**Order of checks in Claude Code auto mode**

In auto mode, Claude Code sends tool calls through a classifier that blocks what it judges irreversible, destructive, or aimed outside your environment. That classifier is not the first check a call meets. Something else applies earlier, which is why you can keep auto mode on and still get a human checkpoint before a push by default. The earlier layer is permission rules, in their three kinds: allow, ask and deny.